A brand-new user who signs up with Claude (a Beta Service) from your connector must be shown your own terms and privacy policy before you create their account. Afterward, run whatever sign-up steps you have without leaving the browser session, and make them quick, given the 30 minutes that Claude's request lasts. You know that the person is new once account lookup finds nothing: it tries `sub`, then the email address, where a match may call for a login first.